**`BetaAbstractBrowserToolset20260801` and `BetaAbstractComputerToolset20260801`**

`BetaAbstractBrowserToolset20260801` and `BetaAbstractComputerToolset20260801` are two beta base classes in the Anthropic TypeScript SDK, and both are used by subclassing. A subclass of `BetaAbstractBrowserToolset20260801` implements the browser toolset and drives a real browser. A subclass of `BetaAbstractComputerToolset20260801` implements the computer toolset and drives a desktop. The two names share the `20260801` suffix and differ only in `Browser` and `Computer`.